**Code review: shared values on Anthropic Go SDK message threads**

The service under review uses message threads (beta), which hold a conversation on the server. Its client has `betaresumption.WithResumes` set, so a thread resumes turns that stopped early by itself.

```go
var sharedSystem = []anthropic.BetaTextBlockParam{{Text: "You are a concise assistant."}}

// for each user
thread := client.Beta.Messages.NewThread(anthropic.BetaMessageThreadCreateParams{
	Model:     anthropic.ModelClaudeSonnet5_6,
	MaxTokens: 1024,
	System:    sharedSystem,
})
```

**Shared slice.** One thread per user is correct, but every thread receives the same `sharedSystem`. A thread does not copy the slices, maps and pointers handed to it, so an edit to this slice can reach later requests, automatic resumes included. Build a fresh value for each user. Note too that `Fork` and `NewToolRunner` share the thread's `MCPServers` slice.

**Timestamp middleware.** The author proposes middleware that writes the current time into `System`. Middleware runs again on every resume, and the API rejects most body edits that differ per request. A timestamp in `System` is one such edit. The same holds when `ResumeIf` drives the resumes.

**Per-call credentials.** The plan is to add a tool runner and pass credentials and MCP servers on each call. With a tool runner, or wherever a manual resume is possible, set both on the thread at creation.

**Overriding a param on resume.** A resume reuses the stopped call's params, and the author hoped to override one with `option.WithHeader`. That does not replace it. Each param has to be replaced separately, either on the resuming call or through a different value in `thread.Params` or the runner's `Params`. Assigning the value already held there, even the zero value, replaces nothing.